The clinical-note-extract skill in Anthropic's experimental Claude for Healthcare plugin uses one pipeline for any number of notes:

```
schema  →  extract-batch.js  →  records[]  →  validation pass  →  report
           (one no-tools                       (span check +
            worker per note)                    per-system code lookup)
```

The script `workflows/extract-batch.js` runs one worker without tools for each note and enforces the schema on the output. The skill's `SKILL.md` is the orchestrator, moving through four steps: define, extract, validate and report.